**The Claude Apps: Plans, Products, and What Carries Across Devices**

Anthropic offers Claude as an app for desktop and for mobile, and neither is limited to paying customers. All six plan types can use the apps: Free, Pro, Max, Ultra, Team, and Enterprise. Access to an app is different from access to every feature inside it, however, because some features are only available to paid plans.

That division shows up in three of the products within the apps. Chat is available on all plans, Free included. Claude Code and Claude Cowork are available on Pro, Max, Ultra, Team, and Enterprise. A person on the Free plan can therefore use the Claude apps and Chat, while Claude Code and Claude Cowork require one of the other five plans. Anthropic's Claude download page also presents Claude Duet, which it describes as "A proactive AI agent for work."

Signing in is what ties the apps together. For a signed-in user, four things sync across all devices: conversations, projects, memory, and preferences. The download page summarizes this as "Claude remembers across your phone, desktop, and the web," so a conversation begun on a phone can be finished at a desk or in a browser. One exception applies to Claude Cowork, where local sessions stay on-device.